**Which Claude Office add-in settings can I set per user as extension attributes on Anthropic's Entra app?**

Eight keys are available:

- `gateway_token`: a per-user API key, which supports rotation.
- `gateway_url`: routes different teams to different gateways.
- `gcp_project_id`: puts different teams on different GCP projects.
- `gcp_region`: a data-residency override.
- `google_client_id` and `google_client_secret`: a different OAuth client per team, which is uncommon.
- `aws_role_arn` and `aws_region`: different Bedrock roles by team.

The add-in receives each value as an `extn.<key>` claim in the user's ID token. Anthropic's app issues `extn.*` claims for no other attribute, so a value stored under any other attribute name never reaches the add-in. The manifest must also have `entra_sso=1` for these attributes to be read.